An earlier version is what remains of a file after it expires, is replaced, or is deleted in a customer-owned Amazon S3 bucket for Enterprise Frontier Safeguards (EFS), a beta feature. It stays for the same number of days again as `ReviewExpiryDays` (`review_expiry_days` in Terraform), the setting for when Safety Case files and your team's responses expire. For a summary, the earlier version stays at most 3 days. Deleting all of a file's versions removes it at once.